`scheduler.sandbox_claim` (environment variable `CMA_SCHEDULER__SANDBOX_CLAIM`) sets when a worker can start a session's sandbox on a self-hosted Claude Managed Agents server. It takes two values. With `immediate`, the default, the sandbox can start as soon as the session is created, which gives the first tool call the shortest wait. With `tool_call`, the start is held until the session's first tool call that needs the sandbox, so a session that makes no such call uses no sandbox.